**Q: I'm picking up a coworker's old project that used Claude Sonnet 4 and Claude Opus 4, and I heard both were shut off. Someone told me Anthropic pointed people to Sonnet 4.6 and Opus 4.8 as replacements. Do I have those versions right?**

Yes, those are the right versions. When Anthropic announced on June 15, 2026 that Claude Sonnet 4 and Claude Opus 4 were retired, it recommended Claude Sonnet 4.6 and Claude Opus 4.8 as the models to use instead. Note that the version numbers differ: 4.6 for Sonnet and 4.8 for Opus.

The switch matters for your project because all requests to Claude Sonnet 4 and Claude Opus 4 on the Claude API return an error until the model ID is changed.